**Questions from people who receive a shared Claude artifact**

*I got an invitation email but have no Claude account. Is that normal?*
Yes. Email invitations, a beta feature for senders on Pro, Max, Ultra, Team, and Enterprise plans, can reach people without an account. You need an account to accept. If an expected email is missing, you may have unsubscribed, an earlier message to you may have bounced, or a daily sending limit may have been reached.

*How do I accept?*
Open the email from Claude, which shows the inviter's email address and the access you'll get. Click "View invitation" and sign in to your existing Claude account in a web browser; the account may use another address. Finish with "Accept and open," or "Accept with this account" when signed in under a different address. Should you see "This invitation isn't available," sign in with the address the invitation went to.

*Do I always have to sign in?*
You do for an artifact shared with you personally or with an organization, and in the second case you must be signed in to that organization. Most artifacts set to "Anyone with the link" open with no account, although some reveal part or all of their content only after sign-in.

*Is it safe to open?*
Open shared artifacts only from people you trust. Someone else's artifact deserves the caution you would give a file from an unknown sender.

*Can others see what I type into it?*
They might. Certain artifacts save information that everyone who opens them can see, like entries in a shared tracker. Find out whether the artifact uses shared storage before you enter sensitive information.